A help-desk technician receives a ticket from an analyst with a Windows laptop. The pasted error reads `Installation was killed before it could finish`, and the technician is about to start checking PowerShell. The wording itself rules that out. In Claude Code, this message comes from the install script used on macOS and Linux, the one run with `curl -fsSL https://claude.ai/install.sh | bash`, and that script also covers installs inside WSL. The native Windows install scripts never print it.

On a Windows machine, then, the message points to an install run through the macOS/Linux script, as happens inside WSL. The technician should ask for the exit code shown in the message, since the fix for a signal-terminated `claude install` step depends on that number.